**Q: My workflow script returns a very deeply nested value. Claude Code allows up to 100,000 levels, so I should be fine at 50,000?**

You won't be, on Claude Code 2.1.299. The 100,000-level figure is what workflow scripts used to allow. Version 2.1.299 changed the rule so that values handed back by workflow scripts are refused when they nest deeper than 28,000 levels, and 50,000 is past that. The 28,000-level limit also applies to values handed back by plugin hooks. A refused value produces an error that names the limit.